The token endpoint of an OAuth-protected Model Context Protocol (MCP) server is what self-hosted Claude Managed Agents contacts to refresh the access token stored in an `mcp_oauth` vault credential. Its exact hostname belongs in `mcp.allowed_hostnames`:

```yaml
mcp:
  allowed_hostnames:
    - mcp.example.com
    - auth.example.com
```

Here `auth.example.com` stands for the token endpoint's host. Without that entry, refresh fails and the agent loses access at expiry.